A rep who had a no-show can ask Claude to request a credit in LeanData, and the same rep can have Claude reschedule or cancel a meeting. Retrieving booking links, checking availability and looking up meetings are also open to reps. These rep-facing tasks come from the LeanData MCP, a plugin in the Claude marketplace.